Traffic to a tax-season FAQ bot swings sharply from week to week, and its developer has been sketching a cron job that totals Claude API costs and messages him once they pass a threshold.

The Claude Console can send that warning by email, provided that Anthropic bills the organization directly. The alert fires when spending in a workspace (a division of the organization's API usage) reaches an amount that he chooses. To set it up, he opens the Spend limits page at `platform.claude.com/spending/spend-limits`, selects the bot's workspace from the dropdown menu under **Workspace limits**, and clicks **Add notification** or **Edit** next to **Email notifications**.

If he also wants a cap on the workspace's monthly spending, that control is on the same page: **Set limit** or **Adjust limit** next to **Monthly spend limit**.